**Line by line: the tool approval snippet for Claude Managed Agents in Python**

This code runs inside the loop that reads a session's stream in Claude Managed Agents (beta), once per tool-use event. It serves calls from subagents, the agents to which a coordinator delegates work, because their requests are cross-posted to the primary thread.

```python
if event.evaluated_permission == "ask" and event.id not in confirmed:
    confirmation = {
        "type": "user.tool_confirmation",
        "tool_use_id": event.id,
        "result": "allow" if approve(event) else "deny",
    }
    client.beta.sessions.events.send(session.id, events=[confirmation])
    confirmed.add(event.id)
```

**The condition.** `"ask"` selects calls that are waiting on the client. A call pauses for approval under `always_ask`, or under `auto` when no determination was reached. The second test skips any ID already in `confirmed`, a set that the developer keeps for the session.

**`tool_use_id`.** The event's own ID is the routing key. From it the server works out which subagent thread is waiting, which is why the dictionary has no `session_thread_id`.

**`result`.** The value is `"allow"` or `"deny"`. The developer writes `approve()`, which can prompt a person or apply a rule, and which should deny when the job runs unattended.

**The send and the last line.** The reply goes to the session as a one-item `events` list, and the ID is recorded afterward.

Approvals are one of two reasons a subagent turns to the client. The other is a custom tool, whose result the client provides. That reply is a `user.custom_tool_result` event keyed by `custom_tool_use_id`. It is sent with the same `client.beta.sessions.events.send` call and is routed by its ID, again without `session_thread_id`.